The unread-output pause, in which the server pauses scripts because the agent has a lot of output that it has not read, can end in termination when a Claude Managed Agents (beta) session with async tools is at its session budget cap. The server ends the paused scripts once none of that thread's calls is running or waiting on you. Saving them requires raising or removing the budget before any open call on that thread gets a result. When the call is one that waits on you, change the budget before you answer it.